**A wiki entry built on a misleading label**

Documenting a campsite booking chatbot, a developer copied a label from the Claude Console into the team wiki: "Our tier: Custom, so the standard monthly ceilings don't apply."

The conclusion doesn't follow. The chatbot runs on Claude Models on Google Cloud (Anthropic managed), the Claude API operated by Anthropic and reached through a Google Cloud project. On this offering, the badge on the **Rate limits** page (`platform.claude.com/spending/rate-limits`) shows **Custom tier** for every organization, whatever its usage tier. An organization on the Start, Build, or Scale tier sees the same badge, and each of those tiers carries a monthly spend cap.

The wiki should record actual values. The **Rate limits** page shows the organization's rate limits, and the Rate Limits API reads them from code. The tier's cap is visible at `platform.claude.com/spending/spend-limits`.